Each Monday, an events coordinator types the same request into her team's Slack channel so Claude will summarize the week's bookings. She has no administrative role and assumes that automating it means asking IT.

Ordinary channel members work with Claude Tag, which is Claude working in Slack channels on Team and Enterprise plans, from inside the channel itself. They have three things to work with: memory, routines, and the `Configure` page. A routine fits her case, because Claude Tag runs standing work on its own, and a Monday-morning routine can post its report before anyone opens Slack. The `Configure` link in Slack opens the channel's settings.

If that page turns out to be read-only, the likely cause is `Channel member edits` being set to `Block`; on the workspace's page or the organization-wide Slack page, that locks it for members in every channel beneath.